**Keeping protected customer values out of agents' view**

To stop agents from viewing protected values in sensitive customer fields, the guidance in the partner-built Zoom plugin for Claude is to configure masking selectors for those fields. The selectors are the setting a developer configures, and the intended result is that the values stay hidden from agents. This advice appears under the heading Privacy Masking, one of the examples in the plugin's cobrowse-sdk skill, in the file `privacy-masking.md`. The Zoom plugin is published in the knowledge-work-plugins repository that Anthropic hosts on GitHub.